"Where does the finished spreadsheet end up?" asks an engineer at a solar installer, whose Claude agent builds a panel layout and cost sheet for each roof. She had planned to make the agent paste the file's contents into a chat reply and rebuild it on her side.

Her job runs as an outcome in Claude Managed Agents (beta), where the agent revises a deliverable until a grader finds that it meets a rubric or the loop otherwise ends. In such a session the agent writes its deliverables to `/mnt/session/outputs/`. Once the session is idle, her code fetches them through the Files API with `scope_id=session.id`, so nothing has to be pasted into a message.

One condition applies: self-hosted sandboxes have no `/mnt/session/outputs/` directory. If the installer moves the agent to a self-hosted sandbox, the code can't rely on that path.